The Enterprise Admin Console, in beta as of September 8, 2026, lets admins manage Claude Desktop on third-party clouds without pushing an MDM (mobile device management) profile and without running a bootstrap server. It does not retire either method. Anthropic states that the console is optional and that MDM profiles and bootstrap servers still work.